A ticket-tagging script for an IT department has two modes: a quick one that turns reasoning off and a careful one that grants it a fixed token allowance. Pointed at Claude Sonnet 5.6, both modes fail with a 400 error. The cause is the `thinking` parameter of the Claude API. Claude Opus 5.6, Claude Sonnet 5.6 and Claude Opus 5.5 accept only adaptive thinking, and they reject both `disabled` and `budget_tokens` with a 400.

There are two valid fixes on these three models. One is to send the adaptive setting, written in the Python SDK as:

```python
thinking={"type": "adaptive"}
```

The other is to drop `thinking` from the request, which also yields adaptive thinking on Opus 5+ and Sonnet 5+. Either way, the script cannot switch thinking off or budget it through this parameter on these models.